More throughput from the Claude API does not always require a higher rate limit. An application that resends the same system prompt, tool definitions, long context documents, or conversation history can have those tokens read from a cache, and cache reads stay outside the input tokens per minute count. The cache hit rate, visible in the Claude Console on the Usage page (`platform.claude.com/spending/api-usage`), helps in refining what gets cached. The feature that does this is prompt caching.